For months, a freelance developer has maintained homemade file-writing code so that a wedding-planning app can export budgets, itineraries, and slide shows. She would prefer something that another party keeps up to date.

Anthropic Skills, the pre-built kind of Agent Skills on the Claude API, cover this ground. Anthropic builds and maintains them, and they are available to all users, so there is nothing for her to upload. Their `type` value is `anthropic`, and their skill IDs are short names: `pptx`, `xlsx`, `docx`, and `pdf`.

She lists the ones she needs in the `container` parameter of a Messages API request, shown here in Python:

```python
container={
    "skills": [
        {"type": "anthropic", "skill_id": "xlsx", "version": "latest"},
        {"type": "anthropic", "skill_id": "pptx", "version": "latest"},
    ]
}
```

The code execution tool must be in `tools` as well, with a model that supports it.